In the Anthropic Python SDK, fast mode is one extra keyword argument on the ordinary `client.messages.create` call. It asks a supported model, here Claude Opus 5.5, for higher output tokens per second at premium pricing. Some other models also need a beta header.

```python
import anthropic

client = anthropic.Anthropic()

response = client.messages.create(
    model="claude-opus-5-5",
    max_tokens=4096,
    speed="fast",
    messages=[
        {"role": "user", "content": "Refactor this module to use dependency injection"}
    ],
)

for block in response.content:
    if block.type == "text":
        print(block.text)
```

The loop prints only content blocks whose `type` is `"text"`.